A finance analyst has been asked whether putting an AI model into a support operation can lower spending without making answers worse. Her director suspects that any saving is paid for in quality. One published data point comes from Anthropic's case study on StubHub, the marketplace for tickets to concerts, games and shows. According to that case study, StubHub optimized its customer service operations with Claude and decreased their costs by over 30%, while the quality of responses improved. The figure applies to customer service operations, so the analyst should not present it as a cut in StubHub's total costs. In her memo she can write that Anthropic reports both outcomes together for StubHub: a cost reduction of more than 30% and better response quality.